**Why didn't I get any reply to my application?**

*I put real effort into my application to Anthropic's External Researcher Access Program and got nothing back, not even a short note with feedback. Is that normal, or did something go wrong?*

It's normal. Anthropic receives thousands of applications each month for this program, which offers free API credits for AI safety and alignment research. To keep a free program of that volume sustainable, Anthropic is unable to respond individually to every applicant, and it doesn't provide explanations for each one. Approved applicants are notified promptly after the monthly evaluation, so if that evaluation has passed without a message, the application was not approved.